Invoices held in Chargebee can be looked up from Claude through four tools. Listing by subscription is the job named in `invoice_lookup-list_invoices_by_subscription_tool`, and listing by customer in `invoice_lookup-list_invoices_by_customer_tool`. A general listing tool is `invoice_lookup-list_invoices_tool`, and retrieval falls to `invoice_lookup-retrieve_invoice_tool`. The Claude marketplace shows this set among the tools of the Chargebee plugin.